**`/bug` in Claude Code: timing and version history**

`/bug`, the Claude Code command for reporting a bug or sharing a conversation, opens its dialog immediately when you run it while Claude is responding. Two older behaviors matter on earlier versions. Before v2.1.232, Claude Code queued the command until the turn finished. Before v2.1.212, both `/bug` and `/share` were aliases of `/feedback`.